The maintainer of a library that implements the Model Context Protocol (MCP) is planning next year's releases. So far he has guessed when older parts of the protocol might disappear by reading scattered notes and discussion threads.

SEP-2596, an MCP process proposal created on 2026-04-17, addresses this planning problem. It defines a lifecycle for individual specification features, separate from the revision lifecycle of the specification document itself. The policy has four parts: three feature states (Active, Deprecated, Removed), the criteria and procedure for moving between them, a minimum window between deprecation and removal, and the documentation required at each transition.

Its goal is a predictable timeline that SDK authors and implementers can plan migrations against. He can sort the features his library uses by state and schedule migrations accordingly. SEP-2596 is a Final, historical record, so he should confirm requirements in the current MCP specification and its changelog.